The Admin API for project tags is a beta feature offered to eligible Claude Enterprise organizations. It includes Get Project Tags, the endpoint at `GET /v1/organizations/apps/projects/{claude_project_id}/tags` that returns a project's tags. Being on Claude Enterprise is not the whole condition, because the organization must also be eligible. A request from an organization that lacks access to project tags receives a `404` response.